**New to MCP here. Could someone show me real JSON for a completion result, both a partial list and a single hit?**

Here are both, following the Model Context Protocol (MCP) 2026-07-28 schema. Each is a `CompleteResult`, the object a server returns for a `completion/complete` request. The first sends three of ten available options, so `hasMore` is `true`:

```json
{
  "resultType": "complete",
  "completion": {
    "values": ["python", "pytorch", "pyside"],
    "total": 10,
    "hasMore": true
  }
}
```

The second has exactly one match and nothing further to offer:

```json
{
  "resultType": "complete",
  "completion": {
    "values": ["flask"],
    "total": 1,
    "hasMore": false
  }
}
```

Notice that `resultType` is `"complete"` in both cases, including the partial list. The `total` and `hasMore` fields are what reveal that options were held back.